Novus, Pendo's product for detecting and fixing usability issues, is set up in two steps. A user links their codebase on GitHub and installs a Novus snippet that detects clicks and records session replays. From then on, Novus surfaces insights continuously. Pendo's Chief AI Officer Zain Lakhani gave the example of Novus reporting a drop in the funnel from checkout to order confirmation and offering a pull request. Claude Managed Agents generates that pull request.